**Finding which bootstrap keys are waiting for approval**

An administrator troubleshooting a device may need to know which keys from the organization's bootstrap server are holding up a configuration, and what the user chose in the **Apply settings from your organization?** dialog. This matters because Claude Desktop applies none of a response while consent is pending. Both answers are in the desktop log, where the app writes the names of the keys pending consent along with the decision that the user made.